**Where can Postgres run with the Aiven plugin for Claude? Can it go in our own cloud account?**

It can, according to the plugin's listing in the Claude marketplace. The Aiven plugin includes a skill named `aiven-postgresql`, which covers fully managed, open-source PostgreSQL on Aiven. Its description names seven clouds: AWS, Google Cloud, Azure, DigitalOcean, OVHcloud, UpCloud and Oracle Cloud. It then adds one more option, which is running PostgreSQL in the customer's own cloud account, an arrangement that the listing labels BYOC. The skill ships in the plugin alongside a second skill, `aiven-getting-started`, and a connector named Aiven that connects to `mcp.aiven.live`.